**So here's a funny one: the local Microsoft 365 connector in Claude Desktop on 3P popped open a browser on one laptop but showed the OS account picker on the others. Why, and can I stop the browser route?**

The local Microsoft 365 connector does its own Entra sign-in through the OS identity broker, the operating system's built-in Microsoft sign-in component. Where the broker is unavailable, which includes every Linux machine, the connector falls back to the system browser. To make the sign-in fail in that situation, set `microsoftAuthBroker` to `required`:

```json
{
  "microsoftAuthBroker": "required"
}
```

This setting needs Claude Desktop 1.49585.0 or later.